One line removed and one line added at line 3 of a sandbox file is reported this way by the code execution tool on the Claude API:

```json
{
  "type": "text_editor_code_execution_str_replace_result",
  "old_start": 3,
  "old_lines": 1,
  "new_start": 3,
  "new_lines": 1,
  "lines": ["-  \"debug\": true", "+  \"debug\": false"]
}
```

The four numeric fields locate the change, and `lines` shows it in diff form, with `-` for the removal and `+` for the addition. The edit replaced `old_str` with `new_str` in the file at `path`, which is the job of the `str_replace` command of `text_editor_code_execution`.